A student building a research agent can get it to open pages, but he cannot find separate actions for returning to the previous page or refreshing the current one. In the browser toolset of the Claude Messages API, one tool covers all of these: `navigate`, whose input type is `BrowserNavigateInput`. It navigates to a URL, or goes back, forward or reloads in history.

The `url` string decides which. It takes either an address or one of the words "back", "forward" and "reload". An input that returns to the previous page looks like this:

```json
{"url": "back"}
```

The protocol may be left off an address, and it then defaults to https://. This input therefore leads to `https://platform.claude.com/docs/en/api/messages`:

```json
{"url": "platform.claude.com/docs/en/api/messages"}
```